After a theme update, the "Donate" button on an animal shelter's website stops reacting. A volunteer developer has `claude-sonnet-5` test the page, but the screen looks identical before and after every click.

A script error can sit behind an unresponsive button, and `read_console` exposes it. This member of the browser use tool (`browser_toolset_20260801`) returns a tab's console output as text: logs, warnings, and errors, one line for each entry. Claude can read the error and skip the repeated screenshots.

The member is off by default. Turn it on only if the executor (the application code operating the browser) implements it and the task needs it:

```json
{
  "type": "browser_toolset_20260801",
  "configs": { "read_console": { "enabled": true } }
}
```

Console content is page-controlled and often includes secrets. The executor should redact credential-like values unwanted in Claude's context and truncate very long entries first.